**Glossary: four terms for how Claude API work ends and arrives**

**Cut-off response.** A Claude API response that carries `stop_reason: "max_tokens"`. The request parameter `max_tokens` caps the output, but the model is never shown that number, so it cannot wrap up as the limit approaches, and the text simply stops mid-thought. An application should record such a response as a failed attempt and should not send the request again with the same cap.

**Sentinel.** A marker string, such as `<CANNOT_REVIEW>`, that the model emits when it cannot proceed and that the application registers as a stop sequence. Generation ends at the marker, so no tokens go to an explanation of why the work could not be done. Unlike the cap, this exit is content-aware: it fires because of what the model found in the task, not because of length.

**Expiry window.** The 24 hours within which batch processing delivers its results asynchronously. The figure is an expiry and not a service-level agreement (SLA). Batches therefore fit jobs with nobody waiting on them, such as evaluation runs, backfills and scheduled jobs, while anything user-facing stays on synchronous requests.

**Flattening.** The rework that can sometimes make an agent's tool loop eligible for batch processing. A request in a batch is single-shot, meaning that the model cannot call a tool, receive the result and continue in the middle of the batch. If the inputs that the tools would have fetched can be gathered up front, the loop collapses into one request. No parameter switches this on. It is an architecture decision, and it alters how the model reasons about the task.